A regional controller oversees two factories and wants to rank them by how much of their planned time the machines were running. Before comparing, he needs to know that both figures were divided by the same kind of number. In Claude for Manufacturing, availability is run time over planned production time, and the `onboarding` skill captures each site's definition of planned production time. The daily-production-report skill tells Claude to read that definition from the `## Plant context` block and to state it in the report. The skill's reason is that two plants computing availability against different denominators are not comparable. The same holds for one plant before and after it changes its definition, so the stated definition matters even within a single site.